**I keep seeing "Level 3+" next to Agent Skills. Is that a premium tier or something?**

No, it's a loading stage. Level 3+ covers the files an Agent Skill bundles beyond its metadata (Level 1) and its `SKILL.md` body (Level 2). Three kinds of material fall under it:

- additional Markdown instructions, such as `FORMS.md` or `REFERENCE.md`
- executable scripts, such as `fill_form.py` or `validate.py`
- reference materials, such as database schemas, API documentation, templates or examples

These load as needed, and Claude accesses them only when they are referenced. Until then they cost no tokens. Once accessed, a reference file loads into context when read, while a script runs through bash and only its output enters context.